# What Notification hooks can return in Claude Code

Notification hooks run when Claude Code sends a notification, but they have no control over it: they can't block the notification and they can't modify it. If such a hook returns the output fields `systemMessage` or `continue`, Claude Code discards both. The `terminalSequence` output field is treated differently, and Claude Code still emits it when a Notification hook returns it.